**I asked our Slack admin to lift the Claude Tag spend limit and she couldn't find the setting. Who actually does this, and where?**

The limit is raised on claude.ai, at `claude.ai/admin-settings/usage/claude-tag`. The admin you need is whoever manages your organization's Claude account at claude.ai, and that isn't necessarily your Slack administrator, so she may be the wrong person to ask. If you don't know who manages the Claude account, ask whoever set Claude up in your workspace. This fix applies to the message that starts "You've reached a Claude Tag spend limit." After the admin raises the limit, mention Claude in the same Slack thread to retry.